Before translating a long manual, a localization app measures the prompt's size so that it can warn the user about very large jobs. The developer builds one request body, which includes the field that says who pays. He has written a helper that copies the body and strips that field before measuring, for fear of a rejection.

The helper can go. The field is `billing_policy`, part of Linked billing, the beta feature that lets customers pay for an app's Claude API usage through their own Claude organization. The token counting endpoint, `/v1/messages/count_tokens`, accepts `billing_policy` and ignores it, so there is no need to remove it before counting tokens.

One condition applies: the endpoint accepts the field when the request has the beta header `user-profiles-billing-2026-10-01`. His counting call should therefore send that header whenever it leaves `billing_policy` in the body.